**Account, session or single file: Zoom Video SDK recording calls**

To delete just one recording file from a Zoom Video SDK session, call `DELETE /videosdk/sessions/{sessionId}/recordings/{recordingId}` (`recordingDeleteOne`). Deleting or listing a whole session's recordings uses DELETE (`recordingDelete`) or GET (`recordingGet`) on `/videosdk/sessions/{sessionId}/recordings`. An account-wide list comes from `GET /videosdk/recordings`. The partner-built Zoom plugin's Video SDK reference files all four operations under the Cloud Recording tag.